**Q: I've coordinated trials for years, and I assumed Anthropic's clinical-trial-protocol skill would have monitors check every entered data point against the originals. Is that what it writes?**

No, it reserves the full check for key data. Source data verification (SDV) means the monitor compares data in the electronic case report form (eCRF) with source documents for accuracy, completeness and consistency. The clinical-trial-protocol skill in the anthropics/healthcare repository specifies 100% SDV for four key data points: the primary endpoint, serious adverse events (SAEs), eligibility and informed consent.

Other data points get targeted SDV, done on a sample of participants. The split appears under monitoring activities in Section 10.7 and again under source documentation in Section 10.9.